Halfway down a long instruction file, a brewery's developer wrote the sentence explaining when Claude should use it: whenever someone asks about scaling a batch recipe. The summary line at the top says only "Brewing help", and the instructions go unused.

In an Agent Skill, the two parts of `SKILL.md` have separate jobs. Each Skill has exactly one `description` field, and Claude uses it to choose the right Skill from potentially 100+ available ones. The remainder of the file provides implementation details and is read only after the Skill becomes relevant. A trigger buried in the body therefore arrives too late, so it belongs in the description:

```yaml
description: Scales beer recipes to new batch sizes. Use when the user asks to resize a recipe or convert batch volumes.
```

That line gives Claude enough detail to decide when the Skill applies.